A support manager at a furniture retailer receives a complaint about a call that began on the company's Zoom Phone line and was handed to the help desk. He wants an internal tool that shows the interaction and what happened during it, and his developer asks which permission to request.

In the classic OAuth scope list shipped with the Zoom plugin for Claude (`classic-scopes.md` in `anthropics/knowledge-work-plugins`), these lookups sit under `contact_center_report:read:admin`, "View all contact center report information". That scope covers List engagements, Get an engagement and Get an engagement's events, which let the tool find the interaction and read its events. It also covers List historical engagement log data and List historical Zoom Phone to Contact Center call journey data, the API named for calls that move from Zoom Phone to Contact Center. Requesting this one scope covers all five calls.